**Scheduling a recurring organization check**

A scheduled job that detects organizations joining or leaving has to read the full listing every time it runs, passing each `next_page` token along until no pages remain. In the Claude Compliance API, the listing to repeat is `/v1/compliance/organizations`. An event-based view is available too: the Activity Feed reports membership events as `org_parent_join_proposal_created`, `org_join_proposal_decided`, `org_deletion_requested`, and `org_deleted_via_bulk`.